**How long does reviewing a clinical trial protocol normally take, and why does Anthropic bring it up?**

According to Anthropic's "Enterprise AI Transformation Guide for Life Sciences," the review can take weeks and several specialist reviewers. The work it describes is checking a trial protocol against regulatory guidance, eligibility criteria and endpoint definitions. The guide cites this burden when it recommends clinical trial protocol analysis as one of three strong first AI pilots. In that pilot, Claude cross-references the protocol against guidance and flags inconsistencies, and a human reviewer validates every finding.